You want tokens shown one by one, but your SDK's tool runner has no per-token streaming. Or the request you need is one the SDK cannot build, or it must go over your own transport. Perhaps a beta helper is unwelcome, or unrelated work has to run in the middle of the loop where per-turn hooks cannot hold it. On the Claude API each of these situations justifies a manual agentic loop, in which your code makes the requests, runs the tools and returns results in place of the beta tool runner.